**Q: Our MCP server runs inside the sandbox and writes files. Surely `read_only` on a memory store blocks it the same way it blocks `edit`?**

It doesn't. On a Claude Managed Agents (beta) self-hosted sandbox, `access: "read_only"` makes the `write` and `edit` tools refuse changes in the store's directory, but other routes to the disk stay open. An MCP server that you serve from the sandbox, a custom tool served from it, and `bash` can all modify those files with no local block.

The store itself is safe in each case. Your worker uploads nothing from a read-only store's directory, so whatever your MCP server writes there affects only the sandbox's copy and never reaches the stored memories.